A miss at a 1-hour breakpoint does not always produce a write charge on the Claude API. When the request's final breakpoint is a 5-minute one that hits, everything through it is charged as a cache read. When every breakpoint misses, there are no reads: 1-hour writes run to the last 1-hour block, then 5-minute writes run to the final block. In prompt caching's mixed-TTL terms, where `A`, `B` and `C` mark the ends of reads, 1-hour writes and 5-minute writes, the first case has all three equal and the second has `A` at zero.